**Questions and answers about Claude for small business**

*What is Claude for small business?*
It is an Anthropic offering that helps owners run and grow a business through ready-to-run workflows, which are prepared tasks the owner signs off on. Examples include answering leads, drafting proposals, running marketing campaigns, closing the books, forecasting cash, preparing payroll and creating reports.

*What does setup involve?*
The owner first links tools such as a CRM (customer relationship management system), accounting, email and payments. Each takes one click, and starting with just one is fine. Next comes installing the Small Business plugin, picking what Claude handles, and setting when each workflow runs: every Monday, at month-end, or when a new lead comes in. The third step is approval. Claude presents its plan before acting, and the owner determines how often it asks.

*What does a workflow produce?*
Marketing is one illustration. Claude can build a posting calendar covering two weeks, with product shots from the owner's store and written captions. All of it goes to the owner for approval.

*What can Claude see in a connected tool?*
Claude's view is limited to what the connected account is allowed to see, and it has that view only when an enabled workflow needs it.

*Can an employee use Claude to get around existing permissions?*
No. Anthropic says the permissions set in each tool still apply. Anything hidden from an employee in Gmail or Docusign remains hidden when that employee works through Claude.

*How does the owner keep track of access or end it?*
The owner sees which tool Claude is touching before anything runs and can disconnect any tool in Settings.